In the claude-tag-oncall plugin from Anthropic, the `incident-investigate` checklists state the rule "Trend beats level" for judging incident severity. Their illustration is that a flat 2% is a different problem from 2% and doubling every ten minutes. To tell the two apart, Claude is told to look at the last few data points, not just the current one. The rule belongs to the severity question "Is it growing?"